The Claude Tag API lets an organization read and change its Claude Tag Bundles programmatically. A Bundle has a name, a description, and instructions, and it can be attached to a Slack channel or Slack workspace. The API's status is beta, and its beta header is `experimental-claude-tag-2026-10-21`. Availability is limited by organization type: only Claude Enterprise organizations can use it.